You can skip installing the Claude Code IDE extension for a single session without editing any configuration file. The `autoInstallIdeExtension` key in `~/.claude.json`, which lets `/ide` install the extension in a running VS Code, Cursor, or Devin Desktop, can stay at `true`. For the one session where no install should happen, give Claude Code the environment variable `CLAUDE_CODE_IDE_SKIP_AUTO_INSTALL` with the value `1`.